If the beta header is present and `thinking.display` is `"titles"`, yet no status lines ever appear, check whether the Claude Messages API request is streaming. The API falls back to the display value `"omitted"` for any request that can't receive titles, and a non-streamed request is one such case. Streaming is therefore one of three requirements, next to the `"titles"` display value and the `thinking-display-titles-2026-12-01` beta, for getting thinking titles, the beta feature that reports what Claude is working on during its reasoning.